**Claude Code v2.1.331 and missing MCP tasks**

Claude Code v2.1.331 is the minimum version for MCP tasks, long jobs that a Model Context Protocol server runs itself, in the VS Code extension and the desktop app. On an earlier version, update the extension or app and start a new session. If the latest update still carries an older version, use a terminal session until an update brings v2.1.331 or later. Tasks can also be missing in the first session after an update, so start another one. When the call still doesn't become a task after these checks, switch to a terminal session.